**What happens if none of our tools are connected to Anthropic's Customer Support plugin? Does it just stop working?**

It remains usable. When the Customer Support plugin from Anthropic's knowledge-work-plugins repository has no support platform, knowledge base, project tracker or CRM connected, it asks you to provide the context manually. It also offers frameworks and templates that you can fill in with your own data. In that situation, the details a connection would have supplied, such as ticket history from a ticketing system or account details from a CRM, are yours to bring. You can add those sources through your Claude settings for the richest experience.